**Choosing a value for `prefix_mismatch_behavior`**

Claude models with preserved thinking tie each thinking block to its prefix, meaning the `system` prompt, `tools`, and messages before it. When the prefix has changed, the block fails the Claude API's prefix check. The beta setting `thinking.block_binding.prefix_mismatch_behavior`, available with the header `thinking-binding-controls-2026-08-01`, offers three choices.

**Pick `"error"` to learn of every failure.** The API answers with a 400 error that names the first invalid block. Sent on every request, it gives one predictable result that code can catch.

**Pick `"drop_block"` to recover a conversation.** After a 400 error, send it on that conversation's later requests. The request then succeeds because the API discards the invalid blocks. You pay nothing for the discarded blocks themselves, yet dropping them can cost more. Don't apply it to all conversations to hide errors.

**Leave it unset or `null` only if your code is ready for the model's own result.** The outcome then depends on the model that receives the request. Claude Fable 5.2, Claude Mythos 5.2, Claude Mythos 5.1, Claude Opus 5.6, and Claude Sonnet 5.6 return a 400 error. Claude Fable 5.1, Claude Opus 5.5, Claude Sonnet 5.5, and Claude Haiku 5.5 may return that error or let the failing blocks through. Message Batches API items are an exception: left unset, they get no error, and the API can drop the failing blocks.

Whichever value you choose applies only to the request that carries it. Failing blocks remain invalid each time they are sent while the change is in place, so repeat the setting on each request that needs it.